A 3D rendering service reports that a job is done, and the assistant passes that on to Claude. Seconds later the render worker emits one more log line about cleaning up temporary files, and the developer's forwarder queues it for Claude too.

The forwarder should discard that line. With async tools on the Claude API, a custom tool call that was answered with `"status": "running"` stays open and accepts more results only until its final result. A result is final when its `status` is `completed` or `failed`, when it has `is_error: true`, or when it has neither field. After the final result, the application sends nothing more for that call and drops any output that arrives later.

A simple fix is to record each `tool_use_id` as ended when its final result goes out, and have the forwarder check that record first.